**CLAUDE.md, skills and permission modes in Claude Code**

CLAUDE.md, skills and permission modes are three ways to configure Claude Code. A CLAUDE.md file holds instructions, and it is written lean so that Claude actually follows it. Skills package procedures that get repeated. A permission mode is picked to suit each job. The Claude Academy course Claude Code in Action teaches all three.